**`pip` finished without complaints. How do I see which `anthropic` version my interpreter really loads, and whether the new HTTP library came along?**

After installing the `anthropic` Python SDK 1.x, run this in the same environment your app uses:

```bash
python -c "import anthropic, httpx2; print(anthropic.__version__)"
```

It imports both `anthropic` and `httpx2`, then prints the installed SDK version. `httpx2` is the maintained fork of `httpx` that the SDK's HTTP layer moved to in 1.x, so one command covers both halves of your question. The check applies only once 1.x is installed in the environment; if you have merely edited the pin in a manifest, install first. It says nothing about your own call sites, which still need compiling and type checking.